**Q: Let me check my understanding of Custom UI timing on the Zoom Meeting SDK for Windows: the window goes up while the meeting is still connecting, and the video tiles only come once I'm actually in. Right?**

That's correct. Both moments are signalled through the `onMeetingStatusChanged` callback. When it fires with `MEETING_STATUS_CONNECTING`, the app creates its own window and the Custom UI manager; the Custom UI example in the Zoom plugin, from Anthropic's knowledge-work-plugins repository, also creates the video container at this stage. When the callback later fires with `MEETING_STATUS_INMEETING`, the app creates the video elements, which are the tiles inside the container: the active speaker element that follows whoever is talking, and the normal elements subscribed to specific participants.